**Q: I'm writing my first page with the html-plan plugin and I want my teammate to be able to leave feedback anywhere. Someone told me commenting is automatic and I don't have to wire anything up. Is that true?**

Yes, that is correct. In a page made with html-plan, a plugin in the anthropics/claude-plugins-community repository, everything the reader can see is a comment target, meaning something a comment can be attached to. That covers claims, code lines, call rows, arrows, `data-ref` elements in mockups, quotes, notes and list items. The author writes nothing extra to enable it. Note how the list treats mockups: there the targets are the elements that carry a `data-ref="name"` attribute.